**Q: I've generated a key in the AWS Console. Where in Claude Desktop do I enter it for Claude Platform on AWS?**

Use the in-app configuration window of Claude Desktop on 3P:

1. Open **Developer > Configure Third-Party Inference…**.
2. In the **Connection** section, set **Inference provider** to **Claude Platform on AWS**.
3. Set **Credential kind** to **Static API key**. If a script on the device prints the key, choose **Helper script** instead.
4. Fill in the connection fields.
5. Click **Test connection**. A passing test displays how many models the app found.
6. Click **Apply Changes**, then **Save & Restart**.

With **Static API key**, any configuration file you export later contains the key in plain text.